Anthropic Sandbox Runtime (srt) requires three packages on Linux. `bubblewrap` is the container runtime, `socat` is the socket relay for proxy bridging, and `ripgrep` is the fast search tool used for deny path detection. Ubuntu and Debian install them with `apt-get install`, Fedora with `dnf install` and Arch with `pacman -S`. For Ubuntu/Debian:

```bash
apt-get install bubblewrap
apt-get install socat
apt-get install ripgrep
```